A service account in the Claude API with no explicit membership still belongs to the default workspace. Every service account has this membership in that situation; its role is `workspace_user`, and removing it is not possible. It is called the implicit default-workspace membership, and a `ServiceAccountWorkspaceMember` object marks it with `implicit: true`, a field whose type is boolean or null.